**I've been writing software for years, so I tried my Claude prompt several times, found two edge cases and patched the wording for both. Is there still a gap?**

Yes, though you are ahead of someone who tested only once. Trying a prompt a few times and tweaking it for a corner case or two is better than a single test, but it leaves the application exposed. Users often do very unexpected things that the developer hasn't considered, and your fixes cover only the cases you happened to find.

To narrow that gap, run the prompt through an evaluation pipeline, which scores it over a broader range of test cases, and iterate on those objective metrics. Expect more work and cost in return for much more confidence in the prompt's reliability.